**A conversation about spend that belongs to nobody**

*Marta manages chargebacks at an eligible Claude Enterprise organization. Devon maintains its Usage and Cost Analytics API scripts. They are using reports with chat and session tags, which are in beta.*

**Marta:** I charge costs back to departments, and half of engineering's work is in Claude Code sessions outside any claude.ai project. Are we on the right report?

**Devon:** Yes. Chat and session tags are meant for chargebacks where some work isn't in a project. A report by project tag would only make sense if you wanted project tags and nothing more.

**Marta:** Then what is the line without a cost code?

**Devon:** I group by `tags.claude_apps[cost_code]`. The response gives a row to each value that has usage or cost, and it adds one more for usage with no value. That's the line you see.

**Marta:** Can you tell me whose it is?

**Devon:** I take the same request, replace the tag grouping with `actor`, and add a `claude_apps` filter whose value is empty. Written in a URL, the filter is `tags[claude_apps][cost_code][]=`. The result shows who has usage not assigned to a department.

**Marta:** So everyone on that list skipped tagging?

**Devon:** Not necessarily. Some cost has no tag value even when a member tags all their work.

**Marta:** And what lets members tag a session in the first place?

**Devon:** An owner goes to https://claude.ai/admin-settings/tags and sets the tag's **Chats and sessions** setting to **Optional** or **Required**. Members can then add the tag to a chat or session that isn't in a project.